An Analytics API key is the credential for the Claude Enterprise Analytics API. In Claude Enterprise organizations, that API is the one reporting what claude.ai users do in Claude Code. It is separate from the Claude Code Analytics API, which is part of the Admin API and takes Admin API credentials such as an Admin API key. The two APIs have similar names but use different key types.